**Didn't IFS Nexus Black say Claude cuts fault resolution time in half?**

No, the published figure is 25% faster. According to Anthropic's customer story, IFS Nexus Black, working with Claude, resolves faults in assets 25% faster, whether the asset is at a plant, at a site or in the field. The story lists a second result beside that one: IFS Nexus Black helps manufacturers move from reactive repairs, where technicians respond to problems instead of preventing them, to predictive maintenance, where failures are predicted before they happen. The example it gives is the distiller William Grant & Sons, which the story says is set to save millions annually at one distillery site.